**I've paged through every workspace, channel and Bundle target in the Claude Tag API. That means the audit is done, yes?**

Two steps remain. First, open claude.ai and look for access and channels that the API lists leave out. Targets (a Bundle's attachments) show only channels and workspaces, Bundles that Claude Tag manages aren't listed, and channel lists contain only channels that are set up.

Second, compare everything you collected with your policy and flag whatever it forbids. Typical flags are an unapproved Slack channel where Claude is turned on, or a channel whose guest policy is `allow`. The `enabled` and `guest_policy` settings hold those values. The Claude Tag API is in beta and serves Claude Enterprise organizations only.